**Claude for Google Workspace and Google Docs comments and suggestions**

In Google Docs, the beta Claude for Google Workspace sidebar cannot read, reply to, or resolve comments. Paste a comment into the chat when you want Claude to act on it. Claude also cannot accept or reject suggestions that already exist in the document, and the changes it makes land as direct edits, not suggestions. To review each change first, use "Ask before edits", the mode in which Claude describes its planned action and waits for you to click "Allow."